**Troubleshooting a learning session with Claude Opus 5.5**

These entries cover common concerns when Claude Opus 5.5 diagnoses a misconception and then builds a lesson, a workbook and a concept map (a visual linking the concept to related ideas).

**Claude is slow to find what I'm missing.** Check how much you said about what you already know. A statement like "I don't understand statistics" offers little to start from, while "I understand basic probability but I can't follow base rate arguments" marks a boundary, and the misconception usually lives at that boundary. Describing your starting point pays off more than polishing your wording.

**My data is large and messy.** Opus 5.5 scans across large files and datasets before it responds, so it can work with untidy real-world numbers without oversimplifying them.

**I suspect I'm seeing what I want to see in my results.** Ask Claude to test the signal you most want to believe against your own data. A hiring manager might ask whether a recently added case study exercise is a real predictor of success once base rates are factored in.

**I'm worried the pieces won't match each other or my level.** Opus 5.5 persists from diagnosis through artifact creation. Its explanation, lesson, workbook and concept map keep one voice, tuned to your actual comprehension.

**I want to keep learning, but the conversation is getting long.** Opus 5.5 carries instructions through longer conversations without drifting. You can ask for a learning sequence that takes the concept map's topics one at a time, each with a workbook exercise, and the diagnostic context holds as you move along.